Quotes at a camera-rental shop come from an agent on the Claude API. Its developer kept a prompt caching change on Monday and lowered effort on Tuesday, then compared Tuesday's numbers with the original setup and saw a large saving. That comparison credits the effort change with Monday's gain.

The original baseline is the reference for the first lever only. Every later lever is judged against the previously kept configuration, here the cached one. The developer re-runs the eval that covers the traffic class the lever touches (quote requests) and reads pass rate and cost per task together.

If lower effort is cheaper but gets more quotes wrong, it is not an optimization. The diff is reverted, the reason is recorded, and the cached configuration remains the reference for the next lever.